**When sub-tasks need different skills**

Reviewing code for race conditions and writing tests are different jobs. The first needs only `read`, `glob` and `grep`, while the second adds test files and runs them. Claude Managed Agents (beta) handles such a mix by defining one agent per skill, for example a "Concurrency reviewer" and a "Test writer" on `claude-sonnet-5-6`. Each definition picks a model, keeps the `system` prompt narrow and limits tools to the job. Their IDs go into the coordinator's roster, the `predefined_agents` list, beside `{"type": "self"}`. These agents are dedicated specialists.